**Design note: preparing a mixed tool catalog for regex tool search**

Our Claude API agent, running on `claude-sonnet-5-5`, uses hand-written tools plus tools from MCP servers reached through the MCP connector. Tool search lets Claude load tools on demand, and `defer_loading: true` keeps a tool out of context until it is discovered. These are our decisions.

**The search tool is never deferred.** A helper that stamps `defer_loading: true` on every entry would trigger a 400 `invalid_request_error` reading "At least one tool must have defer_loading=false. All tools cannot be deferred." The search entry stays as follows:

```json
{
  "type": "tool_search_tool_regex_20251119",
  "name": "tool_search_tool_regex"
}
```

**MCP tools are deferred through their toolset.** The same helper skips them. For a whole server we set `defer_loading` one time in `default_config` on the `mcp_toolset` entry. For a single tool we use that entry's `configs`.

**Descriptions are written to be found.** With the regex variant, `claude-sonnet-5-5` issues broad patterns such as `".*weather.*"` and not exact matches, so descriptions include common keywords. A tool is missed when the pattern fits none of its name, description, argument names, or argument descriptions. Authors can test candidate patterns locally in Python:

```python
import re; re.search(r"your_pattern", "tool_name", re.IGNORECASE)
```

The flag mirrors the case-insensitive matching of the real search, which means that changing capitalization won't fix a miss.

**Examples stay in the definitions.** Deferred tools keep their tool use examples in `input_examples`. The API expands them alongside the definition once Claude discovers the tool.